**`thread_limit_error` versus `timeout_error`**

`thread_limit_error` and `timeout_error` are two endings of a workflow run, the execution of an agent-written program in Claude Managed Agents (beta). The first follows a workflow's request for more than 1,000 agents: the server declines to start another and the run ends. The second follows the end of the run's lifetime, 24 hours by default or whatever the agent set. The limit of 64 threads working at once produces neither ending, because the run only holds off creating threads until one finishes.